Ingrid has a Kotlin weather server object with its tools in place, but nothing connects it to a client yet. She wants it to communicate through the process's standard input and output, and she was about to read and write those streams herself.

The Model Context Protocol (MCP) Kotlin SDK supplies this as `StdioServerTransport`. The weather server tutorial creates it like this:

```kotlin
val transport = StdioServerTransport(
    System.`in`.asInput(),
    System.out.asSink().buffered(),
)
```

The first argument wraps standard input with `asInput()`, and `in` is written in backticks. The second wraps standard output with `asSink().buffered()`. Ingrid then passes the transport to `server.createSession(transport)`.

One warning comes with this choice. A STDIO-based MCP server in Kotlin must never call `println()`, because writing to stdout corrupts the JSON-RPC messages and breaks the server. Logs belong on stderr or in files.